A prompt audit for a newer Claude model should cover more than the prompts. Tool descriptions and skills are worth auditing as well, since the same outdated patterns tend to turn up in them. Those patterns include over-specific instructions such as "verify twice" or a mandatory step-by-step procedure, contradictory rules, and other wording added for a model the application no longer runs.